**Q: Am I right that once I have a tabular review of the target's contracts, I can feed it straight into the disclosure schedule skill in Anthropic's corporate-legal plugin?**

Yes. In the corporate-legal plugin of the claude-for-legal repository, the skill you mean is `material-contract-schedule`, which builds one specific table, the disclosure schedule. It can consume the output of the `tabular-review` skill directly. The reason given in `tabular-review` is that "the schedule is a filtered, reformatted view of a tabular review." A tabular review is the general grid, with a row per document and a column per data point. Keep in mind the reminder in its summary that every cell is a lead, not a finding, and that verification is required before the review informs a rep, a schedule or a memo.